A developer wants to inspect one revision of a skill and then remove it. Copying the pattern from his listing code, he passes the skill ID right after `ctx`. Go compiles it without complaint, because the argument is just a string.

In the Anthropic Go SDK, the beta methods `client.Beta.Skills.Versions.Get`, `Delete` and `Download` expect the `version` string in that position, not the skill ID. A params struct follows: `BetaSkillVersionGetParams`, `BetaSkillVersionDeleteParams` or `BetaSkillVersionDownloadParams`.

```go
// getParams is an anthropic.BetaSkillVersionGetParams
v, err := client.Beta.Skills.Versions.Get(ctx, version, getParams)

// delParams is an anthropic.BetaSkillVersionDeleteParams
d, err := client.Beta.Skills.Versions.Delete(ctx, version, delParams)
```

`Get` calls GET /v1/skills/{skill_id}/versions/{version} and returns `*anthropic.BetaSkillVersion`. `Delete` sends DELETE to the same path and returns `*anthropic.BetaDeletedSkillVersion`. Within `Versions`, the skill ID is positional only for `New` and `List`.